A reviewer who only reads skills on Claude Models on Google Cloud (Anthropic managed) can work under any predefined IAM role, down to `roles/claude.viewer`: calling `GET /v1/skills` uses `skills.list`, and opening a skill or its versions uses `skills.get`. An author needs `roles/claude.user` or `roles/claude.admin`. Those two roles hold `skills.update` for version changes, plus the permissions for making a skill with `POST /v1/skills` and removing one with `DELETE /v1/skills/{skill_id}`, which are `skills.create` and `skills.delete`.